**Requests to DigiCert from Windows devices**

A firewall log may show Windows devices contacting DigiCert while Claude Desktop on third-party (3P) is in use. Windows sends those requests on the app's behalf to learn whether the app's signing certificates are revoked. If the network blocks them, the rule should be an immediate rejection, after which the app proceeds with no revocation check. This is the app's certificate check, and it happens even under the Locked down security profile, the most restrictive of the example configurations.